**How to start an Outcome in Claude Managed Agents (Python SDK)**

An Outcome attaches a grader agent to a Claude Managed Agents session. The session's own agent, called the writer, produces an artifact, and the grader checks it after each writer turn. The `user.define_outcome` event belongs to the Managed Agents beta, so the call below passes the beta flag `managed-agents-2026-04-01`.

1. Write two strings. The `description` is addressed to the writer and says what to make. The `rubric` is addressed to the grader and says how to check the result.
2. Choose a revision cap. `max_iterations` is 3 if you leave it out and cannot exceed 20. The Claude Cookbook research-brief example uses 5, because its rubric is strict and the writer needs room to revise.
3. Send the event to an existing session.

```python
BETAS = ["managed-agents-2026-04-01"]

resp = client.beta.sessions.events.send(
    session.id,
    betas=BETAS,
    events=[
        {
            "type": "user.define_outcome",
            "description": TASK,
            "rubric": {"type": "text", "content": RUBRIC},
            "max_iterations": 5,
        },
    ],
)
print(resp.data[0].outcome_id)
```

Here `client` is an `anthropic.Anthropic()` instance, `session` was created with `client.beta.sessions.create`, and `TASK` and `RUBRIC` are the strings from step 1.

4. Read the confirmation. The call returns a `BetaManagedAgentsSendSessionEvents` object, and its `data` list holds a `BetaManagedAgentsUserDefineOutcomeEvent`. That event carries two identifiers: `id`, which begins with `sevt_` and names the event, and `outcome_id`, which begins with `outc_` and names the Outcome. It also returns your `description`, `rubric` and `max_iterations`, together with a `processed_at` timestamp.